Lucia's tasks all begin the same way: she tells Claude to install two command-line tools before doing anything else. She would like that preparation to happen once for her whole Claude Code project.

The cloud environment is the place for it. In Claude Code Projects (public beta), every new cloud thread, the cloud session for one task, starts in the project's cloud environment. The environment sets four things:

- which domains threads can reach
- which environment variables they have
- which network secrets are added to their requests
- what the setup script installs before Claude starts

Lucia puts her two installs in an environment's setup script and selects that environment in **Project settings > Environment**. Until she picks one there, her cloud threads use a default environment.